The client assertion is a short-lived JSON Web Token (JWT) that your app's identity provider issues, and it authenticates a pushed authorization request to `auth.claude.com` in Sign in with Claude (beta). It travels in the JSON body of the `POST` to `/v1/oauth/par`. In Python, the entries look like this, where `JWT_BEARER` is the constant for the assertion type and `client_assertion()` returns the JWT:

```python
"client_assertion_type": JWT_BEARER,
"client_assertion": client_assertion(),
```

A public client has no client assertion, so it drops both entries.